**Q: Clicking a project card drops me into a chat. How do I reach the project's actual page?**

Look under the card. On the **Projects** page in Claude Desktop on third-party (3P), some project cards have a **Folders and tasks** link beneath them. For those projects, the card opens the project's chat, and the link opens the project's page, so click **Folders and tasks**. For a card with no such link, clicking the card itself opens the page.

The project's page is the screen that lists the project's tasks and chats. It is also where you review and accept the custom instructions of a project imported from claude.ai.